When a supplier leaves something out of a bid, the claude-for-manufacturing plugin records null and adds the field's name to a list called `fields_missing`. Filling the gap with zero, a default or an assumption that the item is "probably included" is not allowed. Silence on quality clauses is thus not acceptance, and a lot price yields no unit price. Each recorded value must be the supplier's own statement plus its location. The supplier-bid contract sets these terms, drawing on the plugin's rule file `absent-is-not-zero.md`.